**`plugin_warnings` entries**

`plugin_warnings` is an array in the report from Validate Plugin Marketplace Archive, the Claude API endpoint that checks a zipped plugin marketplace. It holds one entry per plugin that has warnings. Each entry has a `name` and a `warnings` array whose objects contain `error_code` and `message`:

```json
"plugin_warnings": [
  {
    "name": "name",
    "warnings": [
      {
        "error_code": "marketplace_sync_zipball_symlink_dangling",
        "message": "message"
      }
    ]
  }
]
```

The code `marketplace_sync_zipball_symlink_dangling` is one example, and more codes may be added. Only Claude Enterprise organizations without HIPAA readiness enabled can call the endpoint.